`client.Beta.Organization.ClaudeTag.Bundles.Domains.New` is the Anthropic Go SDK's beta method for creating a domain on a Claude Tag bundle. Its arguments are `ctx`, the `bundleID` string and a params struct of type `anthropic.BetaOrganizationClaudeTagBundleDomainNewParams`. The request is a POST to `/v1/organizations/claude_tag/bundles/{bundle_id}/domains`, and the method returns `*anthropic.BetaClaudeTagBundleDomain` together with an error value.

```go
client.Beta.Organization.ClaudeTag.Bundles.Domains.New(ctx context.Context, bundleID string, params anthropic.BetaOrganizationClaudeTagBundleDomainNewParams) (*anthropic.BetaClaudeTagBundleDomain, error)
```